One hook, in a file named `register.tsx`, is the only component that the Claude marketplace lists as included with a plugin offering a private notepad for every Claude Code session. That plugin saves notes as a plain file on the user's computer and is used through the `/notes` command. Its name on the marketplace is Session Notes.